**`defer_loading: true` for tools that Claude gets later (beta)**

Setting `defer_loading: true` on a tool in the first Claude API request declares it without offering it yet. This suits applications that know all their tools from the start. Every tool goes into the first request, with the flag on those held back. Later, a system message names a tool in a `tool_addition` block to offer it or a `tool_removal` block to remove it. Send either beta header, `inline-tools-2026-09-15` or `mid-conversation-tool-changes-2026-07-01`; platform support differs by header.

```json
{
  "role": "system",
  "content": [
    {
      "type": "tool_addition",
      "tool": { "type": "tool_reference", "name": "search_tickets" }
    }
  ]
}
```